The digest skill of the Enterprise Search plugin, published in Anthropic's anthropics/knowledge-work-plugins repository, has a rule specific to weekly digests, the ones requested with `--weekly` and covering the last 7 days. For these, it tells Claude to prioritize significance over completeness. Claude is meant to highlight what matters and skip noise, so a weekly digest is a selection of the week's activity across connected tools rather than a full record of it.